Capabilities, API changes and availability stages for Claude Fable 5 and Claude Mythos 5 can be gathered with one request, because Claude Platform covers the two models together. An agent asked about either model can fetch the shared page as Markdown:

```bash
curl https://platform.claude.com/docs/en/about-claude/models/introducing-claude-fable-5.md
```

The page that comes back is "Introducing Claude Fable 5".